**The Coinbase Plugin in the Claude Marketplace: An Overview**

Coinbase is the name of a plugin listed in the Claude marketplace on claude.com. Its listing describes it in one line: "Read-only Coinbase MCP access to market data, authorized balances and holdings, and order history." MCP stands for Model Context Protocol, and Coinbase MCP is the connection through which the plugin reaches Coinbase information.

That description names three kinds of information:

1. Market data.
2. Balances and holdings, which the listing qualifies with the word "authorized."
3. Order history.

One condition covers all three kinds, namely that the access is read-only.

The plugin includes two skills, which are its named components. The first shares the plugin's name and is written in lowercase as `coinbase`. The second is called `coinbase-mcp`.

Of the two, `coinbase` is the one that the listing marks as the place to begin. Its job is to find the right Coinbase product and load that product's workflows. The listing gives three situations in which to start with it: Coinbase setup, product selection, and requests that could use more than one product. Connections are assigned elsewhere, because the listing says that product-specific skills handle them. The `coinbase` skill therefore settles which product a request calls for, and the work of connecting falls to a skill that is specific to that product.